The `resourceLinks` key in a Python Agent SDK `UserMessage.tool_use_result`, which lists the `resource_link` blocks returned by a tool on an external MCP server, is neither always present nor unbounded. The Claude Code CLI omits it when the result has no links and on results from subagents. The CLI also keeps at most 50 links per result and stops adding links once the list reaches 64 KiB of serialized JSON. The key requires SDK 0.2.150 or later and Claude Code v2.1.257 or later.